**My env var in the sandbox holds junk instead of my API key**

*I added `NOTION_API_KEY` to a Claude Managed Agents vault as an environment variable. When the agent prints it with bash, it's some meaningless string. Did the save fail?*

That is the expected behavior. Credentials of type `environment_variable` appear in the sandbox as an opaque placeholder. The real value replaces the placeholder at egress, meaning as the request leaves the sandbox, and only on requests to the credential's allowed hosts. A call to an allowed host such as `api.notion.com` that carries the placeholder verbatim in a request header or body can have the real key swapped in, while a request to any other host gets no substitution. This credential type is not yet supported in self-hosted sandboxes.